`response.content` should be appended in full after a Claude Messages API request that has threshold compaction (beta) enabled. This feature summarizes older context at a token threshold, and the content may include a `compaction` block holding that summary. Saving it as the assistant turn lets the next request continue from the summary. In the Python SDK:

```python
messages.append({"role": "assistant", "content": response.content})
```